**Q: My Python app can run on several Claude models. How do I pick the right text editor tool definition without hard-coding just one?**

Choose the schema stub (the short `type` and `name` object that enables the tool) from the model name. The Claude Academy course "Building with the Claude API" does it with this Python function:

```python
def get_text_edit_schema(model):
    if model.startswith("claude-3"):
        return {
            "type": "text_editor_20250124",
            "name": "str_replace_editor",
        }
    else:
        return {
            "type": "text_editor_20250728",
            "name": "str_replace_based_edit_tool",
        }
```

Names that begin with `claude-3` get `text_editor_20250124` with `str_replace_editor`, and all other names get `text_editor_20250728` with `str_replace_based_edit_tool`. Include the returned dictionary in your request, and Claude expands it into the full tool specification. Version strings for all models are at https://platform.claude.com/docs/en/agents-and-tools/tool-use/text-editor-tool.